**Authenticating to Bedrock by API key, or using Mantle, from Ruby**

Signing in to Amazon Bedrock with an API key became possible in the Anthropic Ruby SDK on 2026-04-01, in release 1.27.0. Developers who want a dedicated client for Bedrock Mantle need a slightly newer version: that client first shipped on 2026-04-07, in release 1.30.0. An application that relies on both features should run anthropic-sdk-ruby 1.30.0 or later.